A parking garage operator scripted its cluster exit as a single uninstall command. A reviewer asks why nothing waits for the running pods to finish going away first.

For a departing Helm install of a Claude Enterprise MCP tunnel, the sequence is to scale to zero, wait until the gateway pods are deleted, and then uninstall. Use the install's own cluster context and name:

```bash
kubectl -n mcp-tunnel scale deployment/mcp-tunnel --replicas=0
kubectl -n mcp-tunnel wait --for=delete pod --timeout=330s \
  -l app.kubernetes.io/instance=mcp-tunnel,app.kubernetes.io/component=gateway &&
  helm uninstall mcp-tunnel -n mcp-tunnel
```

The `&&` means that the uninstall runs only after a successful wait. When the 330 seconds run out, look for a stuck pod with `kubectl -n mcp-tunnel get pods` before running the commands again. On Argo CD or `kubectl apply`, leave out `helm uninstall` and the `&&`, and turn off Argo CD's automated sync first.